While troubleshooting a plugin, Mei asks the Claude Code command line for details of the tool server it installed. She expects to see how the server is launched, as her old notes show, but finds the names of environment variables and no values or launch line.

The output is working as intended. Claude Code 2.1.285, released September 29, 2026, changed `claude mcp get` for stdio MCP servers provided by plugins. An MCP server gives Claude tools, and a stdio one communicates over standard input and output. For these servers the command hides three things: the command, its arguments, and the environment values. Variable names are still shown.

Mei can therefore use `claude mcp get` to check which variables the plugin's server has, but not to read what they contain. The change described only stdio servers that come from plugins.